Catalog entries at an antique-map dealer are assembled from scanned images and auction PDFs. The dealer wants an agent to examine those files, draft a new entry, and fix misspelled place names in older entries. The developer expects to write a PDF loader and an image loader first.

Three built-in tools in the Claude Managed Agents toolset `agent_toolset_20260401` match these chores:

| Chore | Tool | What it does |
|---|---|---|
| Examine scans and PDFs | `read` | Reads a local file, including text, images, PDFs and Jupyter notebooks |
| Draft a new entry | `write` | Writes a file to the local filesystem |
| Fix a place name | `edit` | Performs string replacement in a file |

In a `cloud` environment, Anthropic runs these tools on the session's container, so the loaders are unnecessary. In a `self_hosted` environment, the dealer's worker must supply and run the file tools. The job is local, so `web_fetch` and `web_search` can stay disabled.